**What an MCP server can offer an AI application**

A Model Context Protocol (MCP) server can give an AI application functions to invoke, data to use as context, and templates for structuring interactions with a language model. MCP calls these tools, resources and prompts, and they are its three core server-side building blocks. The general term for such building blocks, which set what information can be shared and what actions can be performed between clients and servers, is primitives.